**Q: I turned desktop alerts off in Claude Code because they were distracting. I guess that kills any notification hook I write?**

No, your hooks keep running. The `preferredNotifChannel` setting, even with the value `notifications_disabled`, changes only how you're alerted. It has no effect on whether `Notification` hooks fire. That event runs when Claude Code sends notifications, and its matcher filters on notification type, such as `permission_prompt` or `idle_prompt`. Leave the matcher out and the handler runs for every type:

```json
{
  "hooks": {
    "Notification": [
      {
        "hooks": [
          {
            "type": "command",
            "command": "/path/to/notify.sh"
          }
        ]
      }
    ]
  }
}
```